Data residency for a Claude API external key config, the CMEK configuration owned by an organization, has exactly one supported value: `"us"`. The setting is open to change only while no workspace references the config. In a request to the beta Update External Key endpoint, `POST /v1/organizations/external_keys/{external_key_id}`, it is sent as the `geo` body parameter, which is optional and nullable and is left unchanged when omitted.